To cut network chatter on her laptop, a site reliability engineer added several environment variables to her shell. Since then, the plugins enabled on her claude.ai account are absent from Claude Code in the terminal, although she signed in with `/login`.

Plugin sync from claude.ai depends on the session fetching feature flags from Anthropic. Where a session doesn't fetch them, those plugins don't sync or load, and setting `CLAUDE_CODE_DISABLE_NONESSENTIAL_TRAFFIC` produces such a session.

Narrower settings behave differently. With only `DISABLE_TELEMETRY` or `DO_NOT_TRACK` set, plugins can still sync on Claude Code v2.1.341 or later. That allowance ends if `ANTHROPIC_BASE_URL` is also pointed at a host that isn't Anthropic's, in which case nothing syncs.

If telemetry is her only concern, she can drop the broad variable, keep `DISABLE_TELEMETRY`, confirm her version, and check where `ANTHROPIC_BASE_URL` points.